**Q: Weird one. While a command runs under srt on Linux, `git config` on my host says "could not lock config file". I only put `.git/config.lock` in `denyWrite`, and it doesn't even exist!**

It exists while the sandbox is alive. Anthropic Sandbox Runtime (srt) uses bubblewrap on Linux, and bubblewrap can deny a path only by mounting over it. For a `denyWrite` path that is absent under a writable directory, a mount point is created first: an empty, read-only file, or an empty directory for a missing intermediate component. That mount point is visible on the host for as long as a sandbox is alive and is removed afterwards. Host tools see the path as existing, which matters for a lockfile, whose existence is its meaning.